The author of a science newsletter app wants one API call that finds current articles on a topic and also reads the best one in full. The existing code makes one call to find links and a second to analyze pasted page text.

A single Messages API request on Claude Platform can do both. List the web search tool (which finds pages) and the web fetch tool (which retrieves their full content) in `tools`. This Python SDK example uses `claude-opus-5-6`:

```python
client = anthropic.Anthropic()

response = client.messages.create(
    model="claude-opus-5-6",
    max_tokens=4096,
    messages=[
        {
            "role": "user",
            "content": "Find recent articles about quantum computing and analyze the most relevant one in detail",
        }
    ],
    tools=[
        {"type": "web_search_20250305", "name": "web_search", "max_uses": 3},
        {
            "type": "web_fetch_20250910",
            "name": "web_fetch",
            "max_uses": 5,
            "citations": {"enabled": True},
        },
    ],
)
print(response)
```

Each tool carries its own `max_uses`: 3 for search and 5 for fetch. Citations are enabled on the fetch tool's definition, and `web_fetch_20250910` is the basic fetch version.